**Q: We route Claude Desktop through a gateway. Do users still have to pick "1M context" to get past 200K tokens?**

Not for the newer models. Claude Desktop v2.19675.0 (2026-10-01) changed the default context window to 1M tokens for third-party (3P) deployments that sit behind a gateway or a custom base URL. The change covered these models:

- Opus 4.7 and later
- Sonnet 5 and later
- Fable 5 and later

Before that release, those models defaulted to 200K tokens in such deployments unless someone picked the "1M context" option. If a user on one of them still starts at 200K, check that their app is on v2.19675.0 or later.